# Mods in Claude Code: hooks, events, and the mods API

A mod is a Claude Code plugin made of JavaScript or TypeScript functions that Claude Code calls in its own process. These functions are event handlers called hooks. Claude Code runs a hook when its event happens, such as a tool call or the spinner being drawn. Mods can change tool calls, prompts, commands, turns, and what the interface draws. They need Claude Code v2.1.287 or later in the terminal, or v2.1.286 or later in the Desktop app.

## Three responses to an event

A hook has three options when its event fires:

1. **Observe.** The hook notes what is happening and lets the event continue unchanged. A hook that counts tool calls and then lets each tool run is observing.
2. **Rewrite.** The hook changes the event before it continues. Adding text after the spinner's word is a rewrite.
3. **Answer.** The hook handles the event itself, so the usual behavior never runs. Refusing a command is an answer.

## One route to the outside

Anything beyond the hook's own code goes through the mods API. That covers drawing, adding a command, calling a model, reading a file, starting a process, and making a network request. No other route exists, which is why Claude Code can list what a mod does before you install it. Running `claude plugin validate` on the plugin's directory prints that list without running the mod.

## When a mod is the right tool

Choose a mod when you want a pane, a band above the prompt, a custom command, or a rewritten event. Drawing is the clearest case. Of the four overlapping ways to extend Claude Code (mods, settings hooks, skills, and MCP servers), a mod is the only one that can draw in the interface.